Before looking at any Kubernetes memory settings, a responder to an out-of-memory (OOM) incident should tell two causes apart: a kill by the kubelet OOM killer, marked by exit code 137, and a memory limit enforced at the application level. Confirming that the kubelet OOM killer was responsible is the first of four triage steps in `managed_agents/example_data/sre/runbooks/oom.md`, the sample OOM runbook that Anthropic includes as example SRE (site reliability engineering) data for the Claude Managed Agents cookbooks in its claude-cookbooks GitHub repository.